**Q: Code review flagged `File.Create(file.Filename)` in my Managed Agents download loop (C#). What should the loop look like instead?**

Your code didn't pick `file.Filename`: the agent or the uploader did. Build the local path from `file.ID` instead, and print the filename if you want a record of it. The loop should also page through the listing with `Paginate()` and pass over anything whose `Downloadable` isn't `true`.

```csharp
var outDir = Directory.CreateDirectory(Path.Combine("session_files", session.ID));
var files = await client.Beta.Files.List(new() { ScopeID = session.ID, Betas = ["managed-agents-2026-04-01"] });
await foreach (var file in files.Paginate())
{
    if (file.Downloadable != true) continue;
    using var download = await client.Files.Download(file.ID);
    await using var target = File.Create(Path.Combine(outDir.FullName, file.ID));
    await (await download.ReadAsStream()).CopyToAsync(target);
    Console.WriteLine($"{file.ID} {file.Filename}");
}
```